**`labels_key` in `integrate_datasets`**

`labels_key` decides which model the `integrate_datasets` function of the scvi-tools skill (Anthropic's bio-research plugin) trains. If it is given and present in `adata.obs`, scVI trains for up to 200 epochs, scANVI (the semi-supervised model that uses cell type labels) is initialized from it and trained for up to 50 epochs, and the embedding is stored as `X_scANVI`. Otherwise scVI alone trains for up to 200 epochs and the embedding is stored as `X_scVI`.

```python
model = scvi.model.SCANVI.from_scvi_model(
    scvi_model,
    labels_key=labels_key,
    unlabeled_category="Unknown"
)
model.train(max_epochs=50)
rep_key = "X_scANVI"
```